**Worked example: one session with Jamf's self-evaluation skill in Claude Cowork**

The engineering team at the software company Jamf keeps a performance review spreadsheet covering seven areas across levels from Associate to Principal, and some competencies do not apply to certain roles. The team built a skill (a guided, reusable workflow) in Claude Cowork that turns the spreadsheet into a conversation. This walkthrough follows the account that Jamf software engineer Nick Benyo gave Anthropic.

**Setup.** The skill asks the engineer for their name, level and role type. From those answers it builds a personalized checklist of competencies to cover.

**Questioning.** For each competency, it asks about a specific behavior, listens to the answer and pushes for a concrete example. Benyo's illustration is an engineer who writes "I do thorough code reviews," which could have passed as finished in the old process. The skill follows up: what review, what feedback did you give, what changed because of it?

**Getting unstuck.** When the engineer is stuck, the skill can pull up their recently closed Jira tickets to jog their memory.

**Finishing.** A typical session lasts 60 to 90 minutes, with a visible checklist tracking progress. It ends with two outputs: a file the engineer can review and paste back into the original spreadsheet, and a summary report containing a level assessment and development plan.

**What changed.** Benyo said engineers previously either rushed through the evaluation or were overwhelmed and avoided filling it out entirely, which left managers working with inconsistent results. With the skill, he said, engineers leave feeling they had a real conversation instead of an awkward exercise in self-promotion.